Six is the number of tools that Claude Code gains for working with LogRocket data. Two discover resources (`list_organizations` and `list_projects`), one takes broad natural language queries (`use_logrocket`), two deal with sessions (`find_sessions` and `watch_sessions`), and one queries analytics (`build_metric`). The full set comes from the LogRocket plugin in the Claude plugin marketplace.